Ahead of a quarterly meeting, a pension fund trustee wants to understand why the fund's return differed from its benchmark and which broad market factors were behind it. Her analyst works in Claude and is checking whether a plugin goes beyond choosing portfolio weights.

Pyvar Portfolio Analytics, a plugin in the Claude marketplace, does. Besides optimisation and Sharpe, Sortino and drawdown measures, its 50 functions cover Brinson attribution and Fama-French factor models, which the plugin's summary line lists as FF5. Those two areas match the trustee's questions about the benchmark gap and the factors. The same summary line names three further areas: PCA, HMM and ESG. The analyst reaches all of them through the plugin's one skill, `pyvar-portfolio-analytics`, which runs the functions on the live pyvar.com API.